# Amazon Bedrock and Claude: An Overview

Amazon Bedrock is a fully managed service through which developers reach foundation models (FMs) built by leading AI companies, Anthropic among them. Its defining trait is that a choice of high-performing models sits behind a single API, so one interface gives access to models from several companies.

Anthropic's Claude models are part of that selection. A team curious about Claude can experiment with the models inside Amazon Bedrock and evaluate how well they suit the team's own use case.

Model access is only one part of the offering. Amazon Bedrock also supplies a broad set of capabilities needed for building generative AI applications with security, privacy, and responsible AI.

On the operational side, Amazon Bedrock is serverless. Customers have no infrastructure to manage, which fits its description as a fully managed service.

**Review questions**

1. *How many APIs does a developer use to reach the different foundation models in Amazon Bedrock?* One. The service exposes its choice of models through a single API.
2. *Can Claude be tried out there?* Yes. Amazon Bedrock lets users experiment with Anthropic's Claude models and evaluate them against a specific use case.
3. *How much infrastructure does the customer manage?* None, because Amazon Bedrock is serverless.